A database restore in self-hosted Claude Managed Agents, which replaces the deployment's database with a backup, causes unfinished turns to run again. Because those turns execute a second time, the tool calls inside them can repeat. An operator planning a restore should therefore expect that a tool an agent already called during such a turn may be called once more afterward.